Two requests reach Daniel, an HR analyst at a retail chain, on the same morning. The operations director wants help deciding how many people next year's teams need and how to arrange them. The finance lead wants a document showing how many employees there are and how many have left.

The Human Resources plugin for Claude Cowork has a different skill for each request. For the director's question, Daniel uses `/org-planning`, which covers headcount planning, org design and team structure optimization. For the finance lead, he uses `/people-report`, which generates headcount, attrition, diversity or org health reports.

Headcount appears in both descriptions, so the purpose decides: planning and structure go to `/org-planning`, and producing a report goes to `/people-report`. Both skills come with the plugin, which may not be available yet where an admin manages plugins.